HTTP 401, or an expired session, has a two-step check in Claude Desktop on 3P when the app uses in-app Google sign-in to reach Claude Models on Google Cloud (Anthropic managed), the Claude API operated by Anthropic and billed through Google Cloud. In-app sign-in is the method where users click **Sign in with Google Cloud** and authenticate in a browser. First confirm that the user has signed in again. If the error continues after that, ask the Google administrator whether a Context-Aware Access rule blocks the OAuth client.